A PHP auction site already pushes failed jobs back onto its own queue, so its developer wants calls to Claude to give up at the first error. The exception is the end-of-day sales digest, which runs outside the queue and deserves several more tries.

The `maxRetries` request option of the Anthropic PHP SDK, built with `Anthropic\RequestOptions`, handles both needs. Set on the client, it becomes the default for all requests, and `0` turns retries off. Passed to a single call, it applies to that request:

```php
use Anthropic\Messages\Model;
use Anthropic\RequestOptions;

$client = new Client(requestOptions: RequestOptions::with(maxRetries: 0));

$digest = $client->messages->create(
    maxTokens: 1024,
    messages: [['role' => 'user', 'content' => $salesData]],
    model: Model::CLAUDE_OPUS_5_6,
    requestOptions: RequestOptions::with(maxRetries: 5),
);
```

Left unset, the SDK's default is up to two retries.